Troubleshooting Anthropic's async tool loop tutorial program for the Claude Messages API starts with how it ended. An exit with a 400 error comes with a message, and that message can be found in the list of async tool errors. A run in which the response stopped at its token limit needs a larger `max_tokens` value in the loop, followed by another run. The program signals that second case by printing `Claude stopped early: max_tokens`.